A recruiting agency follows a snake_case naming habit and calls its new tunnel route `candidate_search`. The agency's other tools work with Claude, but each call to this one fails during the secure handshake.

In an MCP tunnel for Claude Enterprise, an underscore in a route name can make the proxy log `tls handshake failed` on every request. A wildcard certificate doesn't cover an underscore, so Anthropic rejects the proxy's certificate.

The developer fixes it in three steps:

1. Rename the route using hyphens, as in `candidate-search`.
2. Apply the change.
3. Add the connector in claude.ai with the new URL.

The third step is required because the connector URL, the address Claude uses for this Model Context Protocol (MCP) server, has a subdomain that must match a route. A new route name therefore means a new URL.